# Retrying after server tools have already run

A refusal on the Claude Messages API can arrive after server tools have run and part of an answer exists. Under the fallback credit beta (`fallback-credit-2026-07-01`), the refusal's `stop_details` can hold two values that shape the retry. One is `fallback_credit_token`, which lets a fallback model bill cached content at the read price. The other is `fallback_has_prefill_claim`, which when `true` means that the fallback model may continue the partial answer.

When server tools have run and that flag is `true`, continuation is the only route to the credit. To continue, append the refused `content` as a single assistant message at the end of the conversation, omitting tool calls that have no result and trimming trailing whitespace. Tools that already ran then don't run again. Everything before that message stays as it was: the token requires the prompt, tools and thinking blocks to be repeated exactly.

A retry that starts over loses the token's benefit and can also execute and bill the server tools a second time. How the failed token shows itself depends on the form in which it was sent:

- **A plain string** gives the default behavior. The failed token produces a 400 error, and the application decides what to send next.
- **An object**, `{"token": token, "mode": "best_effort"}`, keeps the request going. The answer is served at the normal price.

The `best_effort` mode removes the error, but it doesn't exempt a request from the server tools rule. The warning about repeated tool charges covers any retry that doesn't continue the response, so code that uses `best_effort` should still build the continuation whenever `fallback_has_prefill_claim` is `true`.